A bike-rental company had a model review each test case for its Claude API trip planner. The developer now wants counts per problem type and a few cases to open first, without searching free text for keywords.

A per-case auditor (one model call per eval case) should return structured JSON:

```
{"case_id": "...", "flags": {"ambiguous": {"flagged": bool, "reason": "..."}, ...}, "overall": "ok" | "review" | "broken"}
```

`flags` maps each flag name to a `flagged` boolean and a `reason`, and `overall` is `"ok"`, `"review"` or `"broken"`. The results are then clustered by flag type, so the top issues surface with example case IDs. In Python, with the parsed replies in `verdicts`:

```python
from collections import defaultdict

clusters = defaultdict(list)
for v in verdicts:
    for name, flag in v["flags"].items():
        if flag["flagged"]:
            clusters[name].append(v["case_id"])

for name, ids in sorted(clusters.items(), key=lambda kv: -len(kv[1])):
    print(name, len(ids), ids[:3])
```